**Q: What shipped in Claude Code 2.1.350 and 2.1.351?**

The changelog for Claude Code, Anthropic's agentic coding tool for the terminal, gives each of those two versions the same single line: "Bug fixes and reliability improvements". Neither entry names a feature, a setting, a command or a particular fix. The itemized changes closest before them belong to version 2.1.349, whose long entry covers additions such as subscribing to events from MCP servers and the built-in Claude Platform plugin. The next itemized entry after them is 2.1.352, which added `/code-review --stack`, among other things.